**It loads cleanly, so it works, right?**

*My Claude Code plugin loads with zero errors. I figure that's all the testing it needs before I hand it to my team.*

A clean load shows that Claude Code accepted the plugin. It doesn't show that the plugin steers Claude the way you intended, and a plugin can pass the first test while failing the second.

The tool for measuring behavior is `claude plugin eval`, a command you run in your shell, not inside a session. You write test cases, and the command runs them both with the plugin and without it, then scores the difference between the two. That comparison tells you whether the plugin is changing what Claude does on the cases you care about.